**I've worked with scraped docs before and they're usually messy. I take it the scraped Zoom Contact Center reference pages shouldn't be trusted as the definitive API?**

Correct. The partner-built Zoom plugin for Claude, published in the anthropics/knowledge-work-plugins repository, gives that warning in the samples validation summary of its contact-center skill. It says scraped reference pages include parser artifacts, namely `TODO` and error pages, and that they should not be treated as canonical API surfaces. For settling conflicts about Zoom Contact Center, the plugin ranks the current official docs first and the current platform API reference second, ahead of the latest shipped SDK headers or binaries and the samples.